# How to read repository changes to a Claude Tag Bundle

These steps apply to Claude Tag events in the Activity Feed, which records changes while the Compliance API is on. The Claude Tag API is a beta for Claude Enterprise organizations only. Event names call a Bundle a "proxy profile".

1. **Find the event.** Look for `ccr_agent_proxy_profile_updated` and check `updated_fields`. The name `github_installation_permissions` marks a repository change. The other two names are `system_prompt_addendum` for instructions, whose text the event never carries, and `plugin_ids` for plugins.

2. **Walk `github_access_changes`.** Each item covers one GitHub organization whose access changed.

3. **Check for a wildcard first.** If the change added or removed an `owner/*` entry, the item names no repositories that gained or lost write access. Compare `previous_access_mode` with `access_mode`; the value `all` stands for `owner/*`.

4. **Read write access by ID.** `repo_ids_added` and `repo_ids_removed` hold the GitHub IDs of repositories that gained or lost write access, and `repos_added` and `repos_removed` hold their names. Prefer the IDs, since a name may be stale.

5. **Read the read-only changes.** `read_only_repo_ids_added` has the IDs of repositories that became read-only, and `read_only_repo_ids_removed` has those that stopped being read-only.

6. **Test both truncation flags.** `repos_truncated` is `true` if a long list of write access changes was cut short. `read_only_repo_ids_truncated` does the same job for read-only changes.

7. **Allow for missing names on removals.** A removed repository shows up by ID alone if the change went through the API and your organization stores data outside the US. The same happens if your organization uses a customer-managed encryption key, might use one, or couldn't be checked for one.